**Marking an attribute `Sensitive` keeps a credential out of Terraform state, so that's enough for the Anthropic Terraform provider, isn't it?**

No. REVIEW.md in anthropics/terraform-provider-anthropic points out that `Sensitive` alone only hides a value in plan output; Terraform still stores it. The rule is that a credential must not reach the state file or a saved plan. Hand-written code that adds an attribute carrying a credential therefore has to make it write-only, using a pair of attributes:

- `<name>_wo`, with `WriteOnly` set, carries the credential.
- `<name>_wo_version`, its sibling, says when to send the credential again.